Intermediate CAs pass the upload step of a Claude Enterprise MCP tunnel without any error, which makes them easy to mistake for a working choice. They don't meet the type requirement for the tunnel's certificate authority (CA), which asks for a private, self-signed root. The problem appears afterward: if the tunnel has no other CA besides the intermediate, each request fails.